`lib/anthropic.rb` in the Anthropic SDK for Ruby is a single explicit list of `require_relative` calls. The gem has no autoload, and users `require "anthropic"` themselves, so each new file is added to that list in dependency order. A standard library that the gem starts using goes into `manifest.yaml`. The Steepfile loads every entry of that manifest as an RBS library, so a stdlib without RBS signatures must also be put in the Steepfile's exclusion list, or `steep check` fails.